Changing which regulators are watched, updating the policy library index or moving the materiality threshold does not require repeating the entire setup interview in Claude's Regulatory Legal plugin. Each of these belongs to the user's regulatory practice profile, and a single item can be adjusted through a guided process while the full `cold-start-interview` is skipped. The skill for making such one-off changes is `customize`.